A funeral home chain and one of its independent affiliates both use an obituary-drafting app, and each pays for its own Claude usage. To save a lookup, the developer signs the affiliate's calls with the chain's credential and labels them with the affiliate's ID. The Claude API rejects them.

This is how linked billing works on Claude Platform (in beta, so behavior can change). A request authenticated with a customer's access token doesn't need the `anthropic-user-profile-id` header, but it may name only that customer's user profile. Naming another profile returns a `400 invalid_request_error` with no error code. Setting `bill_to: "self"` in `billing_policy` with that token returns the same thing.

On the chain's token, the developer should name the chain's profile or omit the header. Drafts that the app itself pays for must go out as the app's operator service account.